**Did networking defaults change after self-hosted Claude Managed Agents 0.14.0? I support one team on Kubernetes and another on Docker Compose.**

They changed on both platforms, for any upgrade from 0.14.0 or earlier.

For the Kubernetes team, `helm upgrade` now requires `egress.mode`, and it has to be set in every sandbox values file. To keep the old default, set the mode to `publicInternet` and provide `egress.clusterCIDRs` and `egress.cmaServer` with it.

For the Docker Compose team, port 8400 listens only on `127.0.0.1`, so clients on other machines can't connect to it directly. Serving remote clients takes a TLS proxy on the Docker host.